Type `none` in the Claude API's `tool_choice` parameter switches tool calling off for a request, so Claude cannot use any tool:

```json
{"type": "none"}
```

The restriction on forced tool use does not touch it. Claude Fable 5.1 and 5.2, Claude Mythos 5.1 and 5.2, Claude Opus 5.5 and 5.6, and Claude Sonnet 5.5 and 5.6 return a 400 for the forcing types `any` and `tool`, yet they accept `none`, just as they accept the default `auto`, under which Claude decides whether to call a tool.